For a progress display that lists the stages of a multi-phase job, a client needs labels for the run and for every phase in it. Claude Managed Agents (beta) provides those labels, with descriptions, in one event tied to each dynamic workflow run. The display should allow for a limit of 64 characters per name, since anything beyond that length is dropped from the event. That event is `workflow_run.created`. It describes the run's outline only and does not contain the workflow that the agent wrote.